**Decision guide: tool runner or manual loop in Go?**

A Go program that uses tools with the Claude API can let the SDK's beta tool runner (`BetaToolRunner`) manage the conversation, or it can write the loop by hand. The runner is the recommended choice unless one of the cases below points elsewhere.

**Must a person approve a tool call before it executes?** A manual loop fits. Custom logging and conditional execution are the other two standard reasons to choose one. Writing it involves four jobs: describe the tools with `ToolParam`, check each response's `StopReason`, execute the requested tools in your own code, and send `tool_result` blocks back to the model.

**Is the program already built on the tool runner?** Then an approval requirement does not force a rewrite. Put the gate in the tool's handler, the function that runs when the tool is called, and deny the call there.

**Are any tools async?** The tool runner doesn't support async tools, so they require a manual loop. That loop follows a separate async-tools pattern, and the standard manual tool loop is the wrong template for it.

**Do the tools live on an MCP server?** The Go SDK's `mcp` package can convert the server's tools into runner tools. If the server is remote and the Claude API can reach it, look at the MCP Connector as the alternative to that conversion.

With none of the manual-loop conditions present, use the runner.